**Sample governance policy for Agent Skills on Claude Platform**

**1. Scope.** This policy covers every Agent Skill, meaning a directory with a `SKILL.md` file and bundled resources, intended for production use with the Claude API.

**2. Stages.** A Skill passes through six stages in order: plan; create and review; test; deploy; monitor; iterate or deprecate.

**3. Planning.** Teams nominate workflows that are repetitive, prone to error, or dependent on specialized knowledge. Each workflow is mapped to an organizational role, and the team then decides which ones are candidates for Skills.

**4. Approval.** No Skill is approved without a security review against the review checklist and an evaluation suite. Authors do not review their own Skills.

**5. Deployment.** An approved Skill is uploaded through the Skills API (`/v1/skills`), which gives workspace-wide access. At the same time it is recorded in the internal registry with its purpose, owner, and version. The registry is maintained by the organization, and the layout below is only this policy's own convention:

```yaml
skill: updating-crm-records
purpose: Update CRM records for the sales team
owner: sales operations team
version: <currently deployed version>
```

**6. New versions.** A new version is promoted only after the full evaluation suite passes. A partial run does not satisfy this rule.

**7. Updates.** Owners revise a Skill when its workflow changes or when evaluation scores decline.

**8. Deprecation.** A Skill is deprecated when its evaluations fail consistently or when the workflow it supported has been retired.